`EnumSchema` covers choice fields in Model Context Protocol (MCP) elicitation forms, which servers request with `elicitation/create` to collect non-sensitive user input via the client. In the 2026-07-28 specification it is a union of three types, two of which are unions themselves. `LegacyTitledEnumSchema` will be removed in a future version in favor of `TitledSingleSelectEnumSchema`.

```ts
EnumSchema:
  | SingleSelectEnumSchema
  | MultiSelectEnumSchema
  | LegacyTitledEnumSchema

SingleSelectEnumSchema:
  | UntitledSingleSelectEnumSchema
  | TitledSingleSelectEnumSchema

MultiSelectEnumSchema:
  | UntitledMultiSelectEnumSchema
  | TitledMultiSelectEnumSchema
```